**Metadata without the transcript for a Claude Code session**

To look up only the metadata of a Claude Code or Cowork session that ran on a user's machine, a Claude Enterprise organization calls:

```
GET /v1/compliance/apps/sessions/local/{session_id}
```

Appending `/messages` returns the transcript, and dropping `/{session_id}` lists sessions across the organization. Each call uses the existing Compliance Access Key and the `read:compliance_user_data` scope. Together these form the local session endpoints of the Compliance API, released in beta on August 11, 2026, and out of beta for Cowork and Claude Code from August 26, 2026.